Claude for iOS and Claude for Android subscriptions can still be cancelled after the app has been removed from the device. For a Pro, Max, or Ultra plan bought on iOS, follow Apple's App Store resource titled "If you want to cancel a subscription from Apple." For a plan bought on Android, follow the Play Store resource titled "Cancel, pause, or change a subscription on Google Play."